**"Reproduce Claude's agentic search benchmark scores in the Messages API"**

This Claude Cookbook recipe, written by Mengting Li and dated June 2026, builds a harness on the Claude Messages API that reproduces published scores on two agentic search benchmarks, DeepSearchQA and BrowseComp. The harness combines three techniques. The first is programmatic tool calling, in which Claude writes code that calls tools from the code execution environment. The other two are server-side compaction and task budgets. The Cookbook tags the recipe under Evals and Tools.